**Token usage of the eight-call `get_expenses` response**

The response that issued eight `get_expenses` calls in the Claude Cookbook's Programmatic Tool Calling tutorial (November 24, 2025) used 2,473 input tokens and 497 output tokens, 2,970 in total. It came from claude-sonnet-4-6 in the traditional tool-calling run on the Claude API, before any expense records had been returned to the model. The Python agent, using the Anthropic SDK's beta Messages endpoint with `advanced-tool-use-2025-11-20`, adds both usage figures to a running count after each request:

```python
total_tokens += response.usage.input_tokens + response.usage.output_tokens
```